**Q: I fly Turkish Airlines a lot. Is there an official way to hook it up to Claude, or only third-party tools?**

There is an official one. The Claude marketplace on claude.com has a Turkish Airlines listing that describes itself as "The official Turkish Airlines MCP App." Its tagline reads "Search flights, plan trips, and manage bookings." To get it, you use the "Add to Claude" button on the listing page, which opens in a new tab. The page is filed among the marketplace's plugins, at claude.com/marketplace/plugins/turkish-airlines, and it says that the app's features work directly inside Claude.